A member who can edit a workbook is able to change its classification values, or delete them, before uploading it to claude.ai. The Compliance API's report reflects that, since Anthropic takes the values from the file as it was uploaded. Reading from the file is also why no configuration is required in Microsoft Purview and no setting has to be enabled. The feature in question is Microsoft Purview sensitivity labels (MIP labels), in beta for Claude Enterprise organizations, though some organizations don't get it.